"I approved it, so why is nothing happening?" asks a mobile developer. Claude Code had been stopped from running a build command, and she approved it while Claude was still busy with another part of the task.

She used the **Recently blocked** tab of `/permissions` in the terminal, where actions stopped by auto mode's safety classifier can be approved with `r` and the approval applied with `Esc`. What follows depends on what Claude was doing when she opened `/permissions`:

- If Claude was idle, it continues and may retry the action.
- If Claude was still working, she waits for it to finish and then sends a message to let it retry.

A retry isn't guaranteed in either case. If none follows, she names the action in her next message. In auto mode, the retried action goes through the check again.